**App registrations and lead time for the Microsoft 365 connectors**

*I'm the Entra admin planning our Claude Desktop rollout on third-party inference. What do I have to register for Microsoft 365 access, and is there any waiting on Anthropic?*

That depends on the connector. For the remote connector, hosted by Anthropic, you own one desktop client app registration, you grant tenant consent to Anthropic's connector app, and you need allowlisting with Anthropic, which takes two to three business days. Build that wait into your schedule.

The local connector, built into the desktop app, asks for less: one dedicated public client app that you own. Allowlisting with Anthropic isn't needed for it, so that step drops out of the plan.